**Q: I want Zoom meetings to open inside my own app. Can't I just create the meeting over REST and hand users the `join_url`?**

Not if the goal is an embedded meeting. The partner-built Zoom plugin for Claude, in the anthropics/knowledge-work-plugins repository, includes a cross-product reference skill named `zoom-general`. Its "SDK vs REST Routing Matrix (Hard Stop)" sends the intent "Embed Zoom meeting in app UI" to the `zoom-meeting-sdk` skill and lists a REST-only `join_url` flow as the path not to take. A guardrail reinforces this: once a user asks for SDK embed or join behavior, the routing should stay in the SDK path.